`capabilities` is an object in the example response of the Claude API's beta Get a Model endpoint, `GET /v1/models/{model_id}`. It reports features one by one, each with a `supported` boolean. The twelve keys are `async_tools`, `batch`, `citations`, `code_execution`, `compaction`, `context_management`, `effort`, `image_input`, `pdf_input`, `server_tools`, `structured_outputs` and `thinking`. A simple entry has this shape:

```json
"citations": {
  "supported": true
}
```